Why does a million cached tokens cost $0.10 to read on Claude Sonnet 5.6 when its base input price is $2? That model's read rate is 5% of base input, shared with Claude Sonnet 5.5, Claude Opus 5.5, and Claude Opus 5.6. Four models go lower, at 2.5%: Claude Mythos 5.1, Claude Fable 5.1, Claude Mythos 5.2, and Claude Fable 5.2. Claude Opus 4.6 uses 10%. This per-model percentage is the prompt caching read price.